**A hand-kept list of every tool name**

The developer of a genealogy research helper wants Claude to have everything that a remote archive server offers. To get there, he has been typing each tool's name into the request and marking it as on, and the list keeps falling out of date.

No list is required. With the MCP connector, the beta Messages API feature for remote Model Context Protocol (MCP) servers, tool settings sit in an MCPToolset in the `tools` array. Omitting both `default_config` and `configs` enables all of the server's tools:

```json
{"type": "mcp_toolset", "mcp_server_name": "example-mcp"}
```

The value `"example-mcp"` is the `name` of the archive's entry in `mcp_servers`, and the request carries a beta header such as `mcp-client-2025-11-20`.

This minimal object is also the migration target for the deprecated `mcp-client-2025-04-04` format: a server definition that had no `tool_configuration` exposed all tools, and this MCPToolset replaces it.